**Finding the Bedrock filter that blocked a request**

When a developer's request through the Claude apps gateway is blocked by an Amazon Bedrock guardrail, the audit log can name the filter responsible, but only once tracing is on, and it is off by default. On a gateway server running Claude Code v2.1.314 or later, add one line to the Bedrock upstream in `gateway.yaml` at the same level as `guardrail`, then restart. The developer must resend the request, after which you read its `guardrail.trace` event. The line to add is `guardrail_trace: true`.

```yaml
    guardrail:
      id: gr-abc123
      version: "1"
    guardrail_trace: true   # beside guardrail, not inside it
```